**Q: The ai-governance-legal setup interview is just questions I answer from memory, right? I don't need to dig up any files?**

No, you should expect to share documents. In the opening of the cold-start interview, which is the setup step of the ai-governance-legal plugin in Anthropic's claude-for-legal repository, Claude tells you that it will ask to see three things: your AI or acceptable use policy, a prior impact assessment if you have one, and your key vendor AI agreements. The scripted opening gives the reason directly: "I'll learn more from those than from anything you tell me." Only the impact assessment carries the condition "if you have one."